**Skeptical of model-graded evals. Did swapping the judge change the HLE verdict on the time-aware prompt?**

Yes. Anthropic gave a single Claude Opus 5.5 agent on the Claude API a time-matters sentence plus an elapsed-time clock such as `[elapsed 252s]`, and graded its Humanity's Last Exam (HLE) answers with two models.

Claude Opus 5, the main judge, showed no clear change: 0.9 points lower, with a 95% interval from 2.5 lower to 0.7 higher, which spans zero. Claude Opus 4.6, the second grader, put the score 1.9 points lower, with a 95% interval from 0.2 to 3.7 lower, which lies entirely on the side of a loss.

Both estimates point downward, so the HLE result does not establish that the technique is free of accuracy cost.